**Q: Does Chat need a special retention setting before our staff can use Claude Fable 5 under the BAA?**

No. Chat on a HIPAA-ready Claude Enterprise plan already operates with standard retention, so it can access Covered Models such as Claude Fable 5, which require 30-day data retention, with no configuration change. That setup is an Eligible Service, meaning Anthropic's Business Associate Agreement (BAA) covers it. The prerequisites are a signed BAA and HIPAA readiness activated on your Enterprise plan. If your organization hasn't activated HIPAA readiness yet, do that first, because BAA coverage of Chat depends on using its HIPAA-ready configuration.